An engineer at a travel agency runs a nightly PHP job that uses dreaming on a memory store. His job was on SDK version 0.40.0, and he wanted to decide where the result goes: sometimes into a fresh store that he can compare with the old one, sometimes straight into the existing store.

The setting for this is `output_behavior`, supplied when creating a dream. It chooses between two outcomes: creating a new memory store, or updating the input store in place.

Versions matter here. The Anthropic PHP SDK added support for dreaming in 0.37.0 (2026-07-16), but `output_behavior` came later, in 0.42.0 (2026-08-13). His 0.40.0 install has dreaming without the choice, so he needs to move to 0.42.0 or newer before setting it.